In some clusters, even a pod that the runner egress rule doesn't cover has no route to `1.1.1.1` on port 443. That matters when you point Claude Code self-hosted runners on Kubernetes at the self-hosted Agent Proxy (public beta), because a startup test confirms blocking by trying that address:

```bash
! connects 1.1.1.1 443
```

In that situation, pick a different address that an uncovered pod does reach on port 443 and put it in the test. The line to edit is in the script of the pod template's init container, `wait-for-egress-rule`, which waits until outside addresses are blocked and the proxy answers.